**Q: What did Claude Code 2.1.334 do to auto-compact on the big-context models, and where can I check the size?**

Claude Code 2.1.334 changed auto-compact's per-model auto setting to near 400K on most current 1M models. This covers `-p` runs and SDK runs too. At release the change was still rolling out, but it was already on for anyone using a third-party provider or running with telemetry off.

To see the size, open `/config`. The same release added an Auto-compact window row there, which displays and lets you change the size that the `/autocompact` command sets.